Writing integration tests for a ski-resort concierge, a QA engineer wants a case for each way that starting an agent session can fail because of one tool setting.

That setting is `async_tools` in Claude Managed Agents (beta, header `managed-agents-2026-04-01`). Three async tools errors can occur at session creation, and every one has the status 400:

| Case | Error code `async_tools_unsupported`? |
| --- | --- |
| The model `does not support async tools` | Yes |
| Async tools `is not available for this session` | Yes |
| The request has `"async_tools": null` | No, only the first two have this code |

An assertion on the status alone passes for all three, so it can't tell them apart. The tests should also check the error code, and for the first two cases the quoted message text. Omitting `async_tools` avoids all three errors.